`max_tokens` on an on-demand compaction request limits the entire call, and any thinking counts toward that limit along with the summary. On-demand compaction is the Claude API beta in which the `compaction` parameter makes Claude return a summary instead of a reply. The value has to be large enough for a long summary. This Python call on Claude Opus 5.6 allows 16,000 tokens, with `history` as the message list:

```python
response = client.beta.messages.create(
    model="claude-opus-5-6",
    max_tokens=16000,
    betas=["compact-2026-09-04"],
    messages=history,
    compaction={"type": "summarize"},
)
```